**The waiting line is empty, but is anything still in flight?**

Before taking her worker servers down for maintenance, Lena, a systems administrator at a publishing house, wants to know whether any of them has taken a job from the Claude environment without confirming it yet. Seeing zero items waiting does not answer that.

The field she needs is `pending`. The Claude API's beta Get Queue Statistics endpoint, `GET /v1/environments/{environment_id}/work/stats`, returns a `BetaSelfHostedWorkQueueStats` object in which `pending` is the number of work items being processed. Here "being processed" has a precise meaning: polled but not acknowledged. The field is a number and defaults to 0.

Lena should read it next to `depth`, which counts the items still waiting to be picked up. A response with `"depth": 0` and `"pending": 3` would tell her that nothing is waiting while three items have been polled and remain unacknowledged.